**Is Claude Managed Agents HIPAA eligible? And if the product as a whole isn't, are some of its individual features?**

The answer to both questions is no. Claude Managed Agents, which is in beta on the Claude API and on Claude Platform on AWS, is not eligible for HIPAA. That status covers all Managed Agents sub-features, so using only one part of the product doesn't make it eligible. The endpoints this data-handling status applies to are `/v1/agents`, `/v1/sessions` and `/v1/environments`. Don't confuse this with zero data retention (ZDR), a separate item that does have an exception for self-hosted Managed Agents under Legacy ZDR. That exception is about ZDR, while the HIPAA status is simply "not eligible".